The first draft from a developer at a ski resort looked like this: `Lift_Status: https://lifts.example.corp/mcp`. He wanted Claude to read lift and trail status from an internal server, and the line had four problems.

A Claude Enterprise MCP tunnel stack needs at least one route, an entry that pairs a name with a server's internal URL. Names may contain only lowercase letters, digits and hyphens, so `Lift_Status` becomes `lift-status`. The URL follows `scheme://host:port`, which means adding the port and dropping the `/mcp` path. Finally, an `https://` URL requires one more proxy setting: either `include_system_cas` or a mounted `ca_file`.

If the server listens on plain HTTP at port 8080, the Helm `values.yaml` entry needs no CA setting:

```yaml
gateway:
  config:
    routes:
      lift-status: http://lifts.example.corp:8080
```